`inference_geo` is a request parameter available on Claude Platform on AWS, the Anthropic-operated Claude platform accessed through an AWS account. It pins inference, meaning the running of the Claude model on a request, to a specific geography. The parameter is set for each request, so every call that should be pinned includes `inference_geo`.